**I've decoded my Azure token while debugging Claude API federation. Which field do I compare with `issuer_url`, and what does `"ver": "1.0"` tell me?**

Compare it with `iss`. In Workload Identity Federation with Microsoft Entra ID, the federation issuer is the record you register with Anthropic for your tenant, and its `issuer_url` has to be exactly the same as the token's `iss` claim. For a v2.0 token, that value includes your tenant ID and the version suffix:

```json
"issuer_url": "https://login.microsoftonline.com/<TENANT_ID>/v2.0"
```

A `ver` claim of `1.0` means Entra issued you a v1.0 token. The v2.0 values don't apply to it, and it needs the v1.0 setup instead. An issuer mismatch shows up as the opaque `401` `authentication_error` response with the message `Authentication failed`.